The error "Client is not connected to any server" means that the Rust Model Context Protocol (MCP) tutorial client received a query while its `session` field was empty. When a session does exist, the query becomes a `{"type": "text", "text": query}` block inside the first user message, and that history goes to the Claude API with the tools through `request_model`. The method responsible for the check and the first request is `MCPClient::process_query`.

```rust
let mut messages = vec![Message::user(vec![json!({"type": "text", "text": query})])];
let mut content = self.request_model(&messages).await?;
```